# Questions about the text inside Claude for M365 diagnostic log records

The Claude add-ins for Excel, PowerPoint, Word, and Outlook send a diagnostic log record to any custom OpenTelemetry collector when they log a warning or an error. Custom collectors are offered to Claude Enterprise organizations and to direct-provider deployments on Amazon Bedrock, Google Cloud Vertex AI, Microsoft Foundry, or an LLM gateway.

**Does the body quote the conversation or the document?**
No. The add-in's code supplies a fixed message, and error messages are not used either. A tool call failing in the main conversation, for instance, yields the body `tool_execution_failed`.

**Do stack traces include the error message?**
They do not. `stack_frames` holds at most three frames, each a function name, a script file or URL, and a line number. The add-in trims each URL to scheme, host, port, and path by default. For an uncaught error, a `pane_crash` record uses `code_position`, `code_positions`, and `react.component_positions` to give file name, line, and column within the add-in's own script files.

**Can any detail attribute quote outside text?**
When the add-in cannot read a settings document, `reason` can quote a value from it. Otherwise `reason`, `outcome`, `kind`, `attempts`, `count`, and `cap` are usually fixed codes or counts, and a few are short phrases from the add-in's code.

**Are MCP connector names visible?**
Yes. Spans reduce a connector tool to `mcp_tool`, but `tool_name` on a diagnostic record reads `mcp__<server>__<tool>`.

**When are those names hashed?**
Hashing applies when an administrator-managed settings document delivers the collector and does not select tool inputs, the `toolDetails` category. The server and tool parts become hashes, so a given tool always has the same value, and the record gains `body.length`, the length of the message.